What ends up in a representation, disclosure schedule or diligence memo is a lawyer's decision, and an automated review table cannot stand in for one of those until a lawyer has read the documents behind it. Anthropic states this limit for its `diligence-grid` cookbook in anthropics/claude-for-legal, whose output cells are leads that need verification. Each cell carries a verbatim quote so checking can go fast: the reviewer opens the document, confirms the quote, and records the check in the `Verified` column.